**The response `model` field as an eval check**

The `model` field in a Claude API response identifies the model that served the request. An eval should read it from the response on a smoke case, a quick trial before the full run, and then assert on every call that it matches the model requested. One difference is acceptable: documented alias-to-snapshot resolution. Any other mismatch, such as a provider fallback or a capacity reroute, should fail the attempt loudly.